The expected-cost estimate is the figure worked out before any billed timing run in Claude API latency optimization. It tells the developer roughly how much real API money the measurement will spend. Two inputs produce it: token counts, taken from the application's logs or from its code, and current Claude API pricing. A figure labeled "estimated" is acceptable as a first answer. In the `/claude-api latency-optimize` workflow, the estimate goes to the developer for approval, and nothing billed runs without a yes. If the developer declines the spend, the work continues with estimates only.